**Troubleshooting: live editing of Google Docs, Sheets, and Slides in Claude**

Live editing opens a Google file in a pane beside the Claude chat, where you can keep working while Claude edits.

**Claude made a local file instead of a Google file.**
A request for a generic "doc" or "deck" produces a local file. Name Google in the request, as in "make a Google Slides deck from these notes," or paste a Google Docs, Sheets, or Slides link to edit an existing file.

**Claude asks to connect something before editing.**
The needed Google Docs, Google Sheets, or Google Slides connector is off. Connect it at the prompt and Claude continues with the request. To turn connectors on ahead of time, click the plus sign in the chat, hover over "Connectors," and toggle them on. Gmail, Google Calendar, and Google Drive have their own toggles in the same place.

**The pane does not appear.**
It works on Claude on the web in Chrome, and on Claude Desktop when the built-in browser is turned on. Every file Claude creates or edits shows as a card in the chat, and selecting the card opens the pane. Where the pane isn't available, select "Open in Google" on the card to view the file in your regular browser.

**The pane wants a Google sign-in.**
Showing the file requires a Google session. Claude on the web relies on the Google account already signed in to your browser, whereas Claude Desktop asks you to sign in inside the pane.

**Claude says the accounts differ.**
The pane's Google account is not the one you connected to Claude. Claude points this out and offers to switch.